**`Extra inputs are not permitted` with context management and Amazon Bedrock**

*Q: Our gateway takes Anthropic-format requests from Claude Code and relays them to Amazon Bedrock. We get a 400 saying `Extra inputs are not permitted`. Could context management be involved?*

Yes, your setup is the common trigger. Claude Code's context management feature sends a beta header together with a body field called `context_management`. If the two are separated, the response is a `400` with that message. You have two fixes: pass both the header and the field through the gateway, or set `CLAUDE_CODE_DISABLE_EXPERIMENTAL_BETAS=1`. Client version matters as well, because Claude Code v2.1.304 and later repeats the request automatically, leaving the pair out.